**How to submit the Enterprise Frontier Safeguards application, by platform**

Enterprise Frontier Safeguards (EFS) is a beta program that needs Anthropic's approval. Applications go through the Verification Portal, Anthropic's site for applying to programs, and the way in depends on your platform.

**On Claude Platform**

1. Open https://portal.anthropic.com/programs/efs-application and sign in with your Claude Console account. If you create an account, choose **Company or organization**.
2. Select the organization that is applying.
3. Click **Start application** and answer the prompts.

**On Claude Platform on AWS or Claude Models on Google Cloud (Anthropic managed)**

1. In the Console, go to the Grants or Programs page and click **Open Verification Portal**. The Console is the only place from which you can sign in to the portal.
2. After signing in, find the **Enterprise Frontier Safeguards** card and click **Apply**.
3. Click **Start application** and follow the prompts.

Answer carefully if the portal asks whether a cloud account that you're linking is for internal use or customer use. Correcting it afterward can require a support request.

You might not see an application at all. A button such as **Set up organizations** or **Accept terms** in its place means that your company is already eligible and can move on to the Finish setup step.

A successful submission shows **In review** on the application's page. A message that your organization isn't eligible yet means something else: the portal didn't send the application, and no decision will come.

Anthropic sends its decision by email. On Claude Platform on AWS and Claude Models on Google Cloud (Anthropic managed), that email might not reach you, so look in the portal as well.